After a productive session, new insights can be captured as suggested updates to the appropriate CLAUDE.md or .claude.local.md file. Users of the CLAUDE.md Management plugin, which is listed in the Claude marketplace and keeps project memory current, get those suggestions by running the command intended for that moment, which the plugin names as follows:

```
/revise-claude-md
```